**Optional headers on List Federation Rules**

The beta List Federation Rules endpoint of the Claude API (`GET /v1/organizations/federation_rules`) accepts two optional headers. `anthropic-version` is a string, and `anthropic-beta` is an array of `AnthropicBeta` values. In curl, the version header can be written as:

```bash
-H 'anthropic-version: 2026-10-21'
```

Separately from these two, the request has to authenticate with an OAuth access token that has the `org:admin` scope; Admin API keys are not accepted.